The crm-autopilot skill belongs to Anthropic's Small Business plugin, which is kept in the GitHub repository anthropics/knowledge-work-plugins. Among the skill's reference files is a worked example titled "clean up a stale deal." It describes an invented scenario built around a HubSpot deal called "Acme Q2 Expansion" and illustrates the skill's cleanup path. The user asks for an audit of that one deal, the skill reports what it finds, and it then waits for the user's approval before changing anything.